**`lossy` in the `readFile()` response (TypeScript Agent SDK)**

`lossy` is an optional boolean on `SDKControlReadFileResponse`, the object that `readFile()` returns in the TypeScript Agent SDK. A value of `true` means that the bytes read weren't all valid UTF-8. In that case, read the file again with `encoding: 'base64'`, which makes the `contents` field hold base64 data. The `lossy` field requires Claude Code v2.1.317 or later.